**Q: Checking my understanding of the Small Business plugin's build-connector skill: even an API token, not just a password, shouldn't be saved in a file or dropped into a URL. Correct?**

Correct. The build-connector skill in Anthropic's Small Business plugin applies one storage rule to every kind of credential. In its words, "Whatever the credential type, it goes into the platform's own credential storage — never into a file, a prompt, or a URL." A read-only token is covered just as much as any other credential. That is consistent with the skill's sample wording for token setup, in which the owner is asked to add the token through the connector settings and is told not to paste it into the conversation.